"Where does the access token come from?" a reviewer asks on a pull request at a commercial greenhouse company. The climate-control agent calls an OAuth-protected MCP server, yet the code contains no token-fetching logic.

The agent runs on Claude Managed Agents with workload authorization grants, a request-only beta on the Claude API, and Anthropic does the fetching. When a session calls the MCP server, Anthropic signs a grant: a short-lived JSON Web Token (JWT) that identifies the agent and the company's organization. That grant goes to the MCP server's authorization server, which returns an access token, and Anthropic makes the MCP call with it.

The developer's part happens a single time. A `wag` credential is added to a vault, and the issuer URL in the response, which identifies the organization, is registered with the authorization server.